A page problem that directly hurts rankings or prevents indexation is rated Critical, and one with significant impact on search engine optimization performance is rated High. A best practice violation of moderate impact counts as Medium, while a minor optimization opportunity counts as Low. This four-level scale fills the Severity column, beside Page, Issue and Recommended Fix, in the on-page issues table of the `/seo-audit` skill in Anthropic's marketing plugin.